Engineering, legal, marketing and HR are among the functions in which teams at Anthropic deploy AI. Readers who want to see how the company does this internally can find Anthropic's account in its Enterprise AI Transformation Guide, whose foreword promises to share how those teams put AI to use across functions.